Upgrading the SDK can remove most of the permission logic from an application that runs custom tools for Claude Managed Agents (beta). Running `allow` calls, holding `ask` calls and skipping `deny` calls can be delegated starting at version 2.16.0 for Python, 1.16.0 for TypeScript and 2.17.0 for Go. What cannot be delegated is approving or denying an `ask` call, which remains a confirmation that the application sends. The components that provide this handling are the tool runners and the environment workers in those releases and newer ones.